**Recognizing an MCP tunnel install path from its compose file**

A teammate hands over a `docker-compose.yaml` for an MCP tunnel on Claude Platform (research preview), and it lists only `cloudflared` and `mcp-proxy`, perhaps with the sample server `hello-mcp` added at the end. The absent `setup` service is expected in one of the two Docker Compose install paths. That path covers local development and testing, and it also covers tunnels where nobody turned on **Set up programmatic access**. It is the manual flow, named "Without programmatic access".